A Claude Platform or Claude Code for Enterprise customer with more than one organization should say so when talking to Anthropic's Sales Team about limiting the storage of inputs and outputs. The reason lies in how Anthropic processes zero data retention (ZDR): each request is reviewed and applied per organization. A customer running two organizations, for example, needs to mention both, since the organization is the unit to which ZDR is applied.